`--price-in` and `--price-out` are options described in the support-desk runbook of Anthropic's single-agent-loop-kit repository. They are added when comparing the `baseline` run, which uses the original router and subagents, with the `single` run, which uses the single-loop agent. Each takes a price in dollars per million tokens for the model being used, and supplying them makes the comparison show cost per task. The comparison step they apply to is:

```bash
python3 ../../skill/scripts/compare.py .claude/hillclimb/support-desk baseline single
```